**CoCounsel Legal: Westlaw Deep Research inside Claude**

CoCounsel Legal is an external plugin kept in Anthropic's claude-for-legal GitHub repository, in the folder `external_plugins/cocounsel-legal`. It brings Westlaw Deep Research into Claude, and it is offered to people who subscribe to CoCounsel Legal.

The research it runs is jurisdiction-specific and covers U.S. federal and state law. Foreign and other non-U.S. law lies outside its intended use. What comes back from a research run is a fully cited report, in which the citations are links to Westlaw and Practical Law sources.

A Deep Research report cites several kinds of material:

- case law
- statutes
- regulations
- administrative materials
- Practical Law
- secondary sources
- current awareness content, a category that includes JD Supra

Westlaw Deep Research is the capability that the connector launches with. The plugin's README states that the connector will expand to additional CoCounsel Legal capabilities over time, and it does not name those capabilities or give dates for them.

The main README of the claude-for-legal repository attaches a warning to its plugins. Every output is "a draft for attorney review — not legal advice, not a legal conclusion, not a substitute for a lawyer."